**Side by side: how `web_search` and `web_fetch` respond to restrictions in Claude Managed Agents**

The two web tools can be limited by the organization and by the environment, yet they report a restriction in different ways. Search drops results, while fetch returns an error result.

| Situation | `web_search` | `web_fetch` |
| --- | --- | --- |
| Organization domain settings on the Console's Capabilities page, plus the agent's per-tool lists | Delivers only results that both allow | Error result if any list excludes the URL |
| Host not matched by `allowed_hosts` in a cloud environment with `limited` networking | Omits that host's results | `url_not_allowed` error result |
| Where domains are set in the Console | `web_search` row of the Built-in tools card | `web_fetch` row of the Built-in tools card |
| Setting edited in the Raw view of the agent's configuration | `user_location` | `max_content_tokens` |

`allowed_hosts` is the environment's host list, and the per-tool lists are the `allowed_domains` or `blocked_domains` on each tool's entry in the agent toolset. Since each tool has its own entry, the two columns can be governed by different lists on the same agent.

The difference shapes debugging. A fetch that was refused leaves an error result to look at. A search that was filtered simply lacks results from the excluded host. When an expected site never shows up in search results, compare it against three places: the organization's web search domain restrictions, the agent's `web_search` list, and, under `limited` networking, the environment's `allowed_hosts`.